The Anthropic Software Directory Terms can be modified by Anthropic at any time without prior notice. After a change, a submitter who continues to submit or maintain Software, such as an MCP server, Skill folder, plugin, or app, in one or more Directories accepts the revised terms by doing so. Directories here means any Anthropic directory, repository, surface, or similar offering.